To build a gallery of good prompting examples, a developer at an animation studio reads past coding sessions that colleagues ran on their own workstations. An administrator has just shortened how long claude.ai conversations are kept, and the developer asks whether the workstation sessions are affected.

They are. In Anthropic's Compliance API these records are local session transcripts, which come from sessions on users' machines in apps such as Cowork and Claude Code. By default they are stored for 6 years. If the organization sets a finite custom conversation retention period, they are stored for that period instead.

The control is the same setting that governs claude.ai chat, file, and project content: the **Data and privacy** page under **Organization settings** in claude.ai. The developer reads the period there before planning the gallery. The Compliance API doesn't capture local sessions for which zero data retention (ZDR) is in effect.